**Q: At home I can upload skills to Claude, but my work account has no create or upload option at all. Is my account broken?**

Probably not. On Claude Team and Enterprise plans, an organization owner can turn off skill creation for users. A missing option may mean one of two things:

- Your organization has **User-created skills** turned off.
- On Enterprise plans with custom roles, your role doesn't include the **Create skills** capability.

Either way, you can still enable and use the skills your owner has provisioned for the organization. If you need to create your own, contact your organization owner.